**Q: Am I right that claude-code-playground won't take my pull request?**

Yes, that matches the stated policy. The anthropics/claude-code-playground repository, which the Anthropic DevRel team maintains, is not accepting outside contributions yet; the README's wording is "We're not accepting outside contributions yet." The warning covers more than code: both issues and pull requests that come from outside Anthropic may be closed without review. So a bug report from an outside user can be closed unread just as a proposed change can. The README refers readers to the repository's `CONTRIBUTING.md` file on this subject.